**Verifying the Organization and the People Behind an Application**

Anthropic accepts applications to its programs through the Verification Portal. When a company uses Claude inside a software vendor's product, the vendor supplies a link that opens the portal, where the company can apply for zero data retention or Enterprise Frontier Safeguards (EFS, in beta). On the portal's screens, the vendor appears as a "platform" or "partner".

The application is meant for established organizations that Anthropic can confirm from public records, and an individual account cannot submit one. Two teams supply the company's basic record. Legal provides the legal name and addresses, the country, number and date of registration, and the majority owner together with any record of ownership. Finance provides one or more publicly available figures, chosen from revenue, valuation, funding raised and number of employees, and names the source. Universities and public bodies give a different set of details. Most answers come from outside the applicant's own team, so requests should go out early.

People are checked as well. The applicant signs in with a work email address on the company's domain and must be an Organization Admin of the company's Claude API organization. The same role is needed in each organization already linked to it in the portal. An applicant whose identity has not yet been verified in the portal also provides a government ID and a selfie.

A second person, the security contact, is named in the application. This contact has to be reachable 24/7 and must be on the company's email domain.

Anthropic reviews every application, and that review can take several weeks.